Code that parses the workspaces where a federation rule is enabled should read them from an array called `data`, whose items are `FederationRuleWorkspace` objects. Next to that array is `next_page`, which has the type string or null yet never holds anything except `null` here. This two-field object is the return shape of the Claude API's List Federation Rule Workspaces endpoint, `GET /v1/organizations/federation_rules/{federation_rule_id}/workspaces`.